**How do I get live events from a Claude Managed Agents session in Python?**

Call `client.beta.sessions.events.stream(session_id=session.id)` in the Anthropic Python SDK. Managed Agents lives under the `beta` namespace, and this method delivers the session's events over server-sent events (SSE). Use the returned object as a context manager, iterate over it, and branch on each event's `type`:

```python
with client.beta.sessions.events.stream(
    session_id=session.id,
) as stream:
    for event in stream:
        if event.type == "agent.message":
            ...  # the agent's output
        elif event.type == "session.status_terminated":
            break
```

Here `client` is an `anthropic.Anthropic()` instance and `session` is a session you already created. Other event types you will meet include `agent.tool_use`, `agent.mcp_tool_use`, `agent.custom_tool_use` and `session.status_idle`.